**How often does an executor actually act on the advisor reminder right away?**

Most of the time, in Anthropic's tests. The setup was the beta advisor tool in the Claude API, which lets an executor model consult a stronger advisor model, with a nudge (a reminder sent as a user message) at turn 2. The share of nudged attempts that called the advisor immediately was 74 percent on Sonnet executors and 98 percent on Claude Haiku 4.5 executors.

Because the response is so often immediate, the turn on which you send the reminder largely determines when the consult happens. A reminder sent too soon can trigger a call before the executor has gathered context, so check when your executor calls without prompting before you pick a turn.